A portal-created internal organization in Enterprise Frontier Safeguards (EFS, in beta) starts without the ability to send requests to Claude. This organization is the separate one that a company offering EFS to customers sets up for its own staff. When it was created in Anthropic's Verification Portal (https://portal.anthropic.com), it must have credits of its own, or a contract, before any request can go out from it.